**Why a usage row's bounds fall on whole hours**

A request for token usage from 10:30 to 14:50 UTC can return rows that cover 10:00 to 14:00. On the Claude API's beta Get Token Usage By Dimension endpoint (`GET /v1/organizations/analytics/usage`), the start and the end of the range are each rounded down to the hour when a row totals the whole requested range. That aggregation is what happens whenever `time_bucket_width`, the parameter for daily, hourly or per-minute buckets, is omitted.

```
GET /v1/organizations/analytics/usage?starting_at=2026-04-01T10:30:00Z&ending_at=2026-04-01T14:50:00Z
```